**Q: I figured swapping our SSO provider for Claude is a back-end change nobody will notice, so I was going to do it Tuesday mid-morning. Any reason not to?**

People will notice. Users of a Claude or Claude Console organization are temporarily signed out during a migration from one identity provider (IdP) to another. The sign-out happens when you delete the old single sign-on (SSO) connection, which signs out everyone with an email address on your verified domains.

Two preparations follow from that. Notify your users in advance that they will be signed out, and schedule the switch for a low-disruption period rather than a busy stretch of the workday. It also helps to tell them that they can sign in via email link until you turn Require SSO back on.